**`validate_python`**

`validate_python(text)` is a Python helper for code-based grading that checks the syntax of Python code generated by Claude in a prompt evaluation. Inside a `try` block it calls `ast.parse(text.strip())`, which creates a Python abstract syntax tree from the text. The function returns 10 when the parse succeeds and 0 when a `SyntaxError` is raised. It requires importing `ast`.

```python
import ast

def validate_python(text):
    try:
        ast.parse(text.strip())
        return 10
    except SyntaxError:
        return 0
```